Amara administers an internal gateway that forwards her company's requests to Claude. Teams complain that it rejects entries it doesn't recognize, because her allowlist only knows custom functions and a few older built-in kinds.

Her list needs to reflect what the `tools` array of the beta Claude Messages API (`POST /v1/messages`) accepts. Alongside custom `BetaTool` definitions and the dated bash, code execution, computer use, text editor, memory, web search and web fetch types, these object types are valid members:

- the browser toolset, `BetaBrowserToolset20260801`
- the computer toolset, `BetaComputerToolset20260801`
- the advisor tool, `BetaAdvisorTool20260301`
- tool search in a BM25 variant, `BetaToolSearchToolBM25_20251119`
- tool search in a regex variant, `BetaToolSearchToolRegex20251119`
- an MCP toolset, `BetaMCPToolset`
- the wait tool, `BetaWaitTool20261101`

Amara adds all seven. The computer toolset is a separate entry from the computer use types such as `BetaToolComputerUse20251124`, and `BetaMCPToolset` has no date in its name.